Tobias teaches an evening course on sales technology. He wants students to build an agent that prepares a rep for a renewal, and he had resigned himself to a weekend of inventing fake customers, meeting notes and sales guidance in a spreadsheet.

The Account Intelligence breakout in Anthropic's `anthropics/agent-sdk-workshop` repository already comes with that material. It runs on mock data of three kinds. The first is account details. The second is recent interaction history, made up of notes from quarterly business reviews (QBRs) and support touchpoints. The third is a sales playbook knowledge base (KB) that covers churn signals, upsell triggers and competitive displacement. The data describes four accounts with renewals coming up, so students can spend their time on the agent's components and system prompt. They launch the exercise with `./workshop breakout account-intelligence`.